A programmatic tool calling request in the Anthropic Python SDK carries two entries in `tools`. The first is the code execution tool at `code_execution_20260120` or later. The second is your own tool, marked with `allowed_callers` so that Claude's code in the container can call it.

```python
client = anthropic.Anthropic()

response = client.messages.create(
    model="claude-opus-5-6",
    max_tokens=4096,
    messages=[{"role": "user", "content": "Compare revenue for the East and Central regions"}],
    tools=[
        {"type": "code_execution_20260120", "name": "code_execution"},
        {
            "name": "query_database",
            "description": "Execute a SQL query against the sales database. Returns a list of rows as JSON objects.",
            "input_schema": {
                "type": "object",
                "properties": {"sql": {"type": "string", "description": "SQL query to execute"}},
                "required": ["sql"],
            },
            "allowed_callers": ["code_execution_20260120"],
        },
    ],
)
```